**Running a single MCP tool by hand**

Checking what one tool of a Python Model Context Protocol (MCP) server returns takes a short sequence in the browser:

1. Go to the Tools section.
2. Select the tool, which opens its testing interface.
3. Enter the required parameters.
4. Click "Execute Tool" (version 2) or "Run Tool" (version 1) and read the results.

These steps take place in the MCP Inspector, which the Python MCP SDK includes.